A Go service that drafts maintenance reports for wind farms has collected opt-in headers over time, and its calls go through the beta client. Nobody remembers which headers still matter for the newer model the team wants.

The `claude-api` skill's `migrate` subcommand, typed as `/claude-api migrate` in Claude Code, does this cleanup. It removes beta headers that the target model doesn't require, such as `effort-2025-11-24`, `fine-grained-tool-streaming-2025-05-14` and `interleaved-thinking-2025-05-14`. It also switches calls back from the beta method. In this Go service, `client.Beta.Messages.New()` becomes `client.Messages.New()`.

The general form and the other SDK spellings change in the same way:

```text
General: client.beta.messages.create()     → client.messages.create()
Java:    client.beta().messages().create() → client.messages().create()
C#:      client.Beta.Messages.Create()     → client.Messages.Create()
PHP:     $client->beta->messages->create() → $client->messages->create()
```